A QA team runs thousands of nightly interface checks on a point-of-sale app, with Claude Sonnet 5 driving the app through computer use. The team sends full-size screenshots, the bill is higher than planned, and they want to know how small the images can get.

For computer use on Claude Sonnet 5, Anthropic's internal testing points to 1080p as a good balance of performance and cost. Workloads that are particularly sensitive to cost can go to 720p or 1366×768, both cheaper options that still perform strongly. The ideal setting depends on the use case, so the team should run its own tests, for instance the same checks at each of the three sizes. Trying different values of the effort parameter, which trades intelligence against token spend and defaults to `high` on Claude Sonnet 5, can also help tune how the model behaves.